**Q: Aren't tools, resources and prompts in MCP all just there for the AI model? Why have three?**

Only one of the three serves the model. MCP (Model Context Protocol) has three core server primitives because each serves a different part of your application stack. Tools serve the model: they give Claude capabilities, and Claude decides when to call them. Resources serve your app: application code fetches their data, typically for UI elements or to add context to conversations. Prompts serve your users: they are predefined workflows that people trigger on demand. In each case the part being served is also the part in control, which is why tools are called model-controlled, resources app-controlled and prompts user-controlled.